**Test plan: channel setup failures in a Claude Tag API client**

These cases cover a Python client for the Claude Tag API, which is in beta for Claude Enterprise organizations. A Set Up Slack Channel request can create the channel and still fail on its settings, so each test checks what the client does with the returned channel ID.

The fixture for the first case is a full error body:

```python
REFUSED = {
    "type": "error",
    "error": {
        "type": "invalid_request_error",
        "message": "settings.model: must be a model the organization is offered",
        "details": {
            "error_code": "slack_channel_set_up_settings_refused",
            "slack_channel_id": "slch_011CZkZmRt4vNq8sHbYw2KdX",
        },
    },
    "request_id": "req_018EeWyXxfu5pfWkrYcMdjWG",
}
```

**Case 1: a refused setting.** Serve `REFUSED` with status `400`. The client should record that the channel is set up with nothing stored and surface the message, which names the setting and the reason. After the setting is corrected, either a settings change or a second setup request passes.

**Case 2: a missing environment.** Serve status `404` with code `slack_channel_set_up_environment_not_found` and the message `settings.environment_id: names no environment the organization can use`. The client must not conclude that the channel is missing, because it stays set up with nothing stored. The expected recovery is a corrected environment setting, sent as a settings change or in another setup request.

**Case 3: an overlapping change.** Serve status `409` with code `slack_channel_set_up_settings_conflict`. The client should treat the returned ID as unreliable, since the competing change might have removed or replaced the channel. It should assume that no setting was stored, apart from the reply mode exception, and resend the setup request only if the setup is still wanted.